A restaurant franchisor gave its menu developer a special Claude allowance for a spring relaunch. The project is over, and an admin script now copies the team's standard figure onto her account by hand, which leaves her with a personal limit that only resembles the default.

Removing the exception is the correct move. In the Spend Limits API, available to Claude Enterprise organizations only, deleting a per-user override makes the member fall back to any inherited seat-tier, group, or organization default. The endpoint is `DELETE /v1/organizations/spend_limits/{spend_limit_id}`, and it needs an Enterprise Admin API key with `write:spend_limits`.

The Python SDK call takes the ID of the spend limit itself, which starts with `spl_`:

```python
import anthropic

client = anthropic.Anthropic()

deleted = client.beta.organization.spend_limits.delete("spl_01RsTuVwXyZaBcDeFgHiJk")
print(deleted.id)
```

The response includes the `id` of the removed limit.